Dana runs a small online candle shop and already works in Claude most of the day, drafting product copy and answering customer emails. Her warehouse work lives in ShipHero, and she is tired of switching tabs whenever a question about the warehouse comes up. She wants to handle that side of the business from the same conversation.

ShipHero MCP fits this need. It is a plugin listed in the Claude marketplace on claude.com, and it connects Claude to a user's ShipHero account. Its listing states the purpose in one line: "Manage your ShipHero operations from Claude." Once connected, Dana can use Claude both to check warehouse activity and to take action in ShipHero. She finds the listing at claude.com/marketplace/plugins/shiphero-mcp and starts from its "Add to Claude" link. Her ShipHero account must have API access enabled.